**We read the user's details once when they log in with Claude and never call back. Is connection management something I can skip?**

For that design, yes. An app that needs a user's details only at sign-in is the plain sign-in case of signing in with Claude (a beta feature).

Sign-in connections, the lasting links between an OAuth app and a user's Claude account, become your concern in four situations: you store refresh tokens for users, a user asks whether your app is linked to their account, you must cut off access for one user (after a token leak, say), or a refresh that used to work starts returning an error.

One neighboring case is separate. An organization that linked your app for billing is managed as a linked customer instead.